# Timeline of a Zoom Windows Meeting SDK program, from start to cleanup

The complete C++ example in the Zoom plugin's Windows message loop guide (anthropics/knowledge-work-plugins) runs in a fixed order. A message loop here means code that removes Windows messages from the queue and dispatches them, which is how SDK callbacks get delivered.

**1. Headers.** The file includes `<windows.h>`, `<zoom_sdk.h>` and `<auth_service_interface.h>`, and uses `ZOOM_SDK_NAMESPACE`.

**2. Initialization.** `main()` sets the web domain, starts the SDK and creates the auth service:

```cpp
InitParam initParam;
initParam.strWebDomain = L"https://zoom.us";
InitSDK(initParam);

IAuthService* authService = nullptr;
CreateAuthService(&authService);
```

**3. Listener registration.** The helper `AuthenticateWithMessageLoop` calls `authService->SetEvent(new MyAuthListener())`. That class derives from `IAuthServiceEvent`, must implement the interface's other required methods too, and overrides `onAuthenticationReturn(AuthResult ret)`.

**4. Request.** The JWT goes into `AuthContext.jwt_token` and `authService->SDKAuth(context)` is called. Any result other than `SDKERR_SUCCESS` makes the helper return false.

**5. Waiting.** The helper loops over `PeekMessage`, `TranslateMessage` and `DispatchMessage`, sleeping 100 milliseconds per iteration to avoid CPU spinning. A `std::chrono::steady_clock` check ends the wait after 30 seconds.

**6. Result.** When the callback fires with `ret == AUTHRET_SUCCESS`, the listener sets `g_authenticated` and the wait ends.

**7. Main loop.** The program keeps draining the queue with `PeekMessage(&msg, NULL, 0, 0, PM_REMOVE)`, does its other work, and sleeps 100 milliseconds each round. On `WM_QUIT` it sets `g_exit` and breaks.

**8. Cleanup.** `CleanUPSDK()` runs last, before `main()` returns 0.